A newsroom's developer hooks Claude up to an article archive. Calls get through the tunnel, but the answers are a 421 one day and a 307 the next, and the developer starts searching the proxy's settings for a fix.

In an MCP tunnel for Claude Enterprise, the proxy hands back whatever the Model Context Protocol (MCP) server sent, without changing it. A `request completed` log line with status 421 or a redirect therefore reports the archive server's own response.

The correction belongs in one of two places:

- **Server settings, for 421:** add the host and port of the route's internal URL to the server's allowed hosts.
- **Connector URL, for 301, 302, 307, or 308:** use the final path, with any trailing slash.

The connector URL is the address entered when adding the connector in claude.ai.